**Q: What's this cloudflared thing in the MCP tunnel setup, and does it listen for incoming connections from Anthropic?**

cloudflared is Cloudflare's open-source tunnel connector, one of two components in the tunnel stack for MCP tunnels on Claude Platform (research preview). The other is the proxy, and both run inside your network alongside your private Model Context Protocol (MCP) servers. cloudflared's connections are outbound-only: it initiates them toward the tunnel edge instead of waiting for inbound ones. Over those connections it carries encrypted traffic from Anthropic to your proxy, which then handles routing to the MCP servers.